**External Researcher Access Program award amount**

The External Researcher Access Program, Anthropic's program for researchers working on high-priority AI safety and alignment topics, applies $1000 in API credits to the account of a successful applicant. Anthropic may approve a higher quantity of credit, but only for rare special cases. The credits are for API use with Anthropic's standard model suite and do not apply to the Claude web app.